`bootstrapHeaders` and `bootstrapHeadersHelper` define HTTP headers for the bootstrap config fetch in Claude Desktop on third-party (3P) deployments, but the bootstrap endpoint is not always their only recipient. Claude Desktop also sends them to a plugin marketplace when two conditions hold. The marketplace must be on the bootstrap server's own origin, and its entry in `allowedPluginMarketplaces` must set `credentialKind: "inferenceCredential"`. Both header keys arrived in version 1.32885.1.